**CA certificate store configuration and AWS requests**

Claude Code's CA certificate store configuration applies to the requests it makes to AWS when using Amazon Bedrock. These include model discovery, token counting, the STS and SSO role-credential calls that resolve AWS credentials, and the setup wizard's credential verification and model checks. A corporate root certificate in the OS trust store or in the `NODE_EXTRA_CA_CERTS` bundle works for them without any Bedrock-specific setup. Versions before v2.1.260 applied this configuration only through a configured proxy, and one wizard credential lookup needed v2.1.261.